**Worked example: comparable summaries for a portfolio of subleases (Claude, Python)**

A property company's legal team holds a large set of sublease agreements and wants a short summary of each. An attorney might want the consent terms, while someone in finance might care only about rent. Any given agreement has no single correct summary, and Claude can struggle to choose among details unless it receives clear direction.

The developer therefore starts by naming the information that every summary should contain, as a Python list:

```python
details_to_extract = [
    "Parties involved (sublessor, sublessee, and original lessor)",
    "Property details (address, description, and permitted use)",
    "Term and rent (start date, end date, monthly rent, and security deposit)",
    "Responsibilities (utilities, maintenance, and repairs)",
    "Consent and notices (landlord's consent, and notice requirements)",
    "Special provisions (furniture, parking, and subletting restrictions)",
]
```

The six entries give the team a natural predetermined format, and Claude can generate structured summaries that follow such a format. Standardized output is more readable, makes dense legal language and jargon easier to comprehend, and allows two agreements to be compared point by point.

Several entries are also metadata. Parties, dates, contract terms and specific clauses are the kinds of information that Claude can extract and categorize automatically. Collected across the portfolio, they make the agreements easier to search, analyze and manage, which is why this kind of extraction suits contract management, compliance checks and searchable legal databases.

To judge the results, the team applies two success criteria. Conciseness asks whether each agreement was reduced to its essential points with no important detail lost, so a brief summary that omits the security deposit falls short. Consistency asks whether the structure and approach stay the same from one summary to the next.